**Q: Steps in the crm-autopilot log-email example?**

There are six. The crm-autopilot skill in Anthropic's small-business plugin (repository anthropics/knowledge-work-plugins) has a happy-path example, built on sample data, of logging an email thread to an existing HubSpot deal. It runs in this order:

1. **Identify intent.** The user said "this thread," so the email path applies.
2. **Gather context.** The skill reads the thread.
3. **Resolve contact and deal.** It finds the HubSpot contact and that contact's open deal.
4. **Execute.** It writes the email activity on the deal.
5. **Approval gate.** No separate gate is needed in this case, because the user explicitly asked for the write.
6. **Report.** It tells the user what was logged and where.